**Q: I added `cache_control` to a short prompt. No error came back, but `cache_creation_input_tokens` is 0. Is my syntax wrong?**

It may be fine. Claude prompt caching requires the prefix, the content up to your `cache_control` marker, to reach a minimum number of tokens. Below that length nothing is cached, marker or not, and the Claude API raises no error. What you see instead is:

```
cache_creation_input_tokens: 0
```

The threshold depends on the model. For example, it is 512 tokens on Claude Opus 5, 1024 on Opus 4.8, 2048 on Opus 4.7 and 4096 on Opus 4.6. Compare the token length of your prefix with the minimum for the exact model you're calling.